### Is putting an email in `subject` enough?

*Claude Tag, Google service account credential. I set `subject` to a coworker's address. Anything else required?*

Yes, one thing on Google's side: the service account needs domain-wide delegation, and a Google Workspace administrator is the one who grants it. On a `gcp_service_account_key` credential in a Claude Tag Bundle, `subject` is an optional `auth` field that holds the email address of the Google Workspace user whom Claude should act as, and using it depends on that grant. If you don't need to act as a person, drop `subject` entirely, and Claude acts as the service account itself. The `key` and `scope` fields stay required either way. The Claude Tag API is a beta limited to Claude Enterprise organizations.